**Plans for Cowork and Research**

Cowork and Research are Claude features that require a paid plan. Both are available on five plans: Pro, Max, Ultra, Team, and Enterprise. Neither is available on the Free plan. Cowork is found in the Claude desktop app alongside Chat and Code, and Research belongs with Connectors and Enterprise Search among the features for working with tools, company knowledge, and the web.